**`BetaManagedAgentsUserCustomToolResultEventParamsContentUnion` (Anthropic Go SDK)**

This beta union type is the element type of `Content` on a Claude Managed Agents custom tool result, so `Content` is always written as a slice of it. For text output, set the `OfText` variant to a pointer to `anthropic.BetaManagedAgentsTextBlockParam` and put the string in `Text`. Send a result only after checking the call's `evaluated_permission`, confirming an `ask` before running the tool and never running or answering a `deny`.

```go
Content: []anthropic.BetaManagedAgentsUserCustomToolResultEventParamsContentUnion{{
    OfText: &anthropic.BetaManagedAgentsTextBlockParam{Text: "All 42 tests passed."},
}},
```